How far a request got, not whether it succeeded, decides if a Claude Tag API response shows budget information. A wrong key, a wrong scope, or wrong headers cause a refusal before the budget check, so nothing about the budget comes back. After the check has happened, a response of any status describes that budget in `anthropic-ratelimit-requests-limit`, `anthropic-ratelimit-requests-remaining`, and `anthropic-ratelimit-requests-reset`. Access to this beta API is limited to Claude Enterprise organizations.